Every four minutes, a timer restarts the song-suggestion service of a karaoke bar chain. A developer added it because the service picks up a new SPIRE token at boot and the token soon expires.

The short life is expected. A JWT-SVID, the signed token a SPIRE workload presents for Workload Identity Federation with the Claude API, lasts 5 minutes by default, which calls for continuous rotation. spiffe-helper is the utility for that. It connects to the SPIRE Agent socket, fetches a JWT-SVID for a given audience (always `https://api.anthropic.com` for Anthropic), writes it to a file, and refetches it before expiry. The application is pointed at that file with `ANTHROPIC_IDENTITY_TOKEN_FILE`.

Daemon mode is the helper's default. Putting this line in `helper.conf` only states it explicitly:

```text
daemon_mode   = true
```